**`Invalid string: must start with "./"`**

This error comes from `claude plugin validate` when a plugin entry in a Claude Code `marketplace.json` gives a relative path as its `source` without the leading `./`. Relative sources resolve from the marketplace root, the directory containing `.claude-plugin/`. Two forms are exempt: the value `"."`, and a bare name under `metadata.pluginRoot`. Any other relative path needs the prefix. The wording applies from Claude Code v2.1.285 on; earlier versions printed `Invalid input` for the same mistake.